`evaluator_prompt`, the example instructions for the reviewing LLM call in the Claude Cookbook evaluator-optimizer recipe (Python, December 2024), names three explicit criteria: code correctness, time complexity, and style and best practices. It tells the model to evaluate only and not to attempt the task. It permits "PASS" only when all criteria are met and the model has no further suggestions for improvement. The opening of the prompt reads:

```text
Evaluate this following code implementation for:
1. code correctness
2. time complexity
3. style and best practices
```